# Authenticating to Amazon Bedrock from a Linux or macOS SSH host

An organization that wants Claude Code on a remote Linux or macOS machine to reach Amazon Bedrock through an AWS profile stored on that machine can use SSH remote sessions in Claude Desktop. Version 7.37095.0 is the earliest Claude Desktop release that signs in with the host's profile, and only those two host operating systems support it. People who have Claude Code sessions saved on the host can resume them too, as part of SSH remote sessions on Amazon Bedrock.